The Agent Proxy is the component that applies the credential for the Claude Tag Notion connector. It injects the Notion credential at the network boundary, which is outside the sandbox. The credential in question is the internal integration secret from Notion that an admin entered in the "Claude's integration secret" field of the connect form.